A long agent task can look stalled when nothing appears on screen between tool calls. Select models, such as Claude Sonnet 5.6 and Claude Fable 5.2, write short notes at those points, but the thinking blocks that hold them arrive empty by default. Two additions to a Messages API request make the text visible: the beta header `thinking-display-updates-2026-08-18` and a `display` value of `"updates"` inside `thinking`. In the Python SDK's `client.beta.messages.create`, those arguments are:

```python
thinking={"type": "adaptive", "display": "updates"},
betas=["thinking-display-updates-2026-08-18"],
```

The beta feature that they enable is called progress updates.